An engineer at a battery company wants Claude Science analyses to run straight on his workstation instead of inside a virtual machine. His Owner has already turned on **Members' computers** and **Remote Control** in **Organization settings > Claude Science**, yet it still isn't possible.

On Team and Enterprise plans, one more setting lives on a different page. To let members run code directly on a Mac, Windows PC, or Linux computer, the Owner must also leave **Desktop** on in **Organization settings > Claude Code**. If someone switched it off earlier, that is the first thing to check.

The feature may also be out of reach altogether, because running code directly isn't available to some organizations, including HIPAA organizations. Where it does work, it gives members less protection for their files than the virtual machine does.